**Q: Can someone paste a working config that runs Prettier after Claude Code edits a file?**

Add this hook to `.claude/settings.json`. It needs `jq` installed.

```json
{
  "hooks": {
    "PostToolUse": [
      {
        "matcher": "Edit|Write",
        "hooks": [
          {
            "type": "command",
            "command": "file=$(jq -r '.tool_input.file_path') && npx prettier --write -- \"$file\""
          }
        ]
      }
    ]
  }
}
```

A hook is a command that Claude Code runs at a given event. Here the event is `PostToolUse`, which fires after a tool call completes, and the matcher `"Edit|Write"` limits it to the Edit and Write tools. The command uses `jq` to read `.tool_input.file_path` into a variable and then passes that path to `npx prettier --write`. Ask Claude to edit a file and confirm that it was reformatted.